The Compliance API is the route Anthropic recommends for retrieving the content of Cowork and Claude Code sessions. Its session endpoints return retained per-session transcripts from Anthropic after the activity has happened. OpenTelemetry (OTEL) logging, which streams per-event telemetry from these two products to infrastructure you run, is able to capture prompts and responses too. That capability does not change the recommendation: when the goal is session content, Anthropic points to the Compliance API. The session endpoints serve Claude Enterprise content only and take a Compliance Access Key with the `read:compliance_user_data` scope.